**Oversized page trees are your executor's responsibility**

Nothing on the API side shortens an enormous accessibility tree for you. In the browser use tool (`browser_toolset_20260801`), input bounds and output conventions are stated to Claude and left unenforced, so the executor, your application's code that drives the browser, must implement them. One such convention limits tree output to 50,000 characters and asks for a mention of the limit inside the returned text. The follow-up is a narrower request, either scoped to an element through `ref` or shallower:

```json
{ "depth": 6 }
```

The member this convention governs is `read_page`.